# Self-test: reading an MCP permission configuration

Study this Python call to Claude Managed Agents (beta), then answer the questions. A permission policy controls which tool calls can run.

```python
agent = client.beta.agents.create(
    name="Dev Assistant",
    model="claude-opus-5-6",
    mcp_servers=[
        {"type": "url", "name": "github", "url": "https://mcp.example.com/github"},
    ],
    tools=[
        {"type": "agent_toolset_20260401"},
        {
            "type": "mcp_toolset",
            "mcp_server_name": "github",
            "default_config": {
                "permission_policy": {"type": "always_allow"},
            },
        },
    ],
)
```

**1. Do the GitHub server's tools wait for confirmation?** They don't. The `mcp_toolset` entry sets `always_allow`, a policy meant only for an MCP server that you trust.

**2. A colleague renames the server to `"gh"` in `mcp_servers`. What else must change?** The `mcp_server_name` value must become `"gh"` too, since it has to match the `name` of a server in that array.

**3. You update the agent so that the MCP toolset uses `always_ask`, which makes each call wait for approval. Which sessions are affected?** Only those created after the update. A running session keeps its original toolset configuration unless you update that session's tools.

**4. How do C# and Go spell the two MCP fields?** C# uses `McpServerName` and `McpServers`, while Go capitalizes the acronym: `MCPServerName` and `MCPServers`. Both languages write `Tools`, `Name` and `DefaultConfig.PermissionPolicy`.

**5. What are the spellings in Java and PHP?** They are `mcpServerName`, `mcpServers` and `defaultConfig.permissionPolicy`.